**Q: I'd like Claude to act more like a career counselor and talk things through with me. Do I have to paste that request at the top of each chat?**

You only need to write it once. Add project instructions to a Claude Project; they shape how Claude engages with your questions and apply to every chat in that Project.

For a counselor style, the instructions could ask Claude to respond with clarifying questions when you express doubts, and to help you think through trade-offs when you propose ideas. That back-and-forth refines both the plan and your own thinking about career decisions.